**Choose Node for large sandboxed uploads through srt**

Where a sandboxed process may upload more than the host can hold, the README of Anthropic Sandbox Runtime (srt) advises running on Node, which holds back a request body when the upstream stops reading. On Bun the SRT process buffers such an upload without bound, which the README describes as a limitation of the runtime. The proxy does try to pause, at 4 MiB of buffered body per tunnel or at the shared 256 MiB. Bun, though, goes on reading connections that the proxy accepted itself, as the one run by `SandboxManager` does. The warning concerns TLS termination with `tlsTerminate`.